A postdoc finds a published theorem whose wording matches the step he is stuck on almost perfectly. Something about the fit still bothers him, and he wants to know whether he may cite it.

Pattern 10, "Same keywords, different theorem", in the verifier patterns file of Anthropic's math-olympiad plugin (claude-plugins-official repository), covers a cited theorem that has the right words while the fit feels off. It says to check pointwise vs averaged, uniform vs a.e. (almost everywhere), and finite vs asymptotic. He states precisely what his proof needs (pointwise? for all x? with what uniformity?) and then what the theorem gives.

Either outcome is possible. Sometimes the weaker version is enough, which closes a gap; sometimes the gap is real. The file's example invokes "Fourier decay ⇒ bound" for a pointwise estimate, when the decay theorem needs curvature that is available only on average.